The `study-plan.yaml` template of Anthropic's claude-for-legal study-plan skill nests its data as in this shortened example:

```yaml
phases:
  - name: learning
    start: 2026-05-08
    end: 2026-06-20
    focus: outlining, flashcards, introductory MBE
subjects:
  evidence:
    priority: high  # weak
    weekly_hours: 5
    methods: [mbe, flashcards, essay]
schedule:
  - date: 2026-05-08
    day: Thursday
    sessions:
      - subject: Evidence
        method: mbe
        duration_min: 60
        n_questions: 25
session_history: []
```

Phases carry `name`, `start`, `end` and `focus`; subjects carry `priority`, `weekly_hours` and `methods`; sessions carry `subject`, `method`, `duration_min` and, for MBE sessions, `n_questions`. The empty `session_history` list is filled by the bar-prep, flashcards, drill and irac skills as sessions complete.